A shift manager at an online grocer wants to see when orders pile up during the week so that he can staff the packing floor. He has Anthropic's Data Analyst plugin installed and a warehouse connected, and he wants to know what to type.

The plugin's create-viz skill, which makes charts with Python, takes a slash command in this shape:

```
/create-viz <data source> [chart type] [additional instructions]
```

The data source comes first. The chart type can be left out, in which case Claude recommends one, and further instructions can follow. For his question, one line is enough:

```
/create-viz Query the orders table and create a heatmap of order volume by day-of-week and hour
```

Here the orders table is the data source and the heatmap is the chart type. The grouping by day of week and hour says what the chart should show.